notion-research-documentation is a skill bundled in Notion Memory, a plugin found in the Claude marketplace. As the plugin's listing describes it, the skill searches across a user's Notion workspace, synthesizes findings from multiple pages, and creates comprehensive research documentation. The documentation that it writes is saved as new Notion pages in place of scattered information that lacked structure.